Sofia, a staff scientist at a small biotech company, has drafted one enormous message for Claude. It requests charts, every pathway, a literature check and follow-up experiments, all before she has seen what her expression data looks like.

Genomic analysis with Claude works best when it is built incrementally. Sofia starts with exploratory data analysis and visualization, reviews the patterns that appear, and then dives deeper into specific pathways.

This checkpoint approach lets her steer toward the most interesting findings instead of trying to do everything at once. Claude Academy's liver example follows that order. The first prompt asks for differentially expressed genes, a heatmap and enriched pathways, and a follow-up prompt then narrows to the extracellular matrix and its remodeling in pediatric liver. Sofia can split her draft likewise and write the second message after reading the first results.